**Q: How do I decide whether web searches by my Terraform-managed Claude agent run on their own or wait for a confirmation?**

Use the permission policy for the tool. In the Anthropic Terraform provider's `anthropic_beta_agent` resource, `tools.agent_toolset_20260401.configs.web_search.permission_policy` controls whether web search tool calls are auto-approved or require confirmation. It is an optional block with three options: `always_allow`, `always_ask` and `auto`. Each option is a nested attribute with no fields of its own, so it is written as an empty object. This example, placed in the `web_search` block, selects `always_ask`:

```terraform
permission_policy = { always_ask = {} }
```